The plugin-settings skill in the plugin-dev toolkit says to always add two patterns to a project's `.gitignore`: `.claude/*.local.md` and `.claude/*.local.json`. Its reason is that Claude Code plugin settings files, such as `.claude/my-plugin.local.md`, are user-local and should not be committed to the repository. The entry it gives looks like this:

```gitignore
# Plugin settings (user-local, not committed)
.claude/*.local.md
.claude/*.local.json
```